A codeless 400 from the Admin API, meaning one with no code in `error.details.error_code` on a request about an admin, points first to the credential and the sending address. An `ant` CLI token needs an admin user and, with IP allowlisting on, a listed address. A federation rule token cannot manage admins. An API key needs the exception for API keys, plus an admin linked account for a personal or service account key. If these conditions are met, the organization might not support managing admins through the API, so try the Claude Console.